Writing to the file that the model's pending Write, Edit or NotebookEdit targets is one way a person's mod in Claude Code could perform the model's call before it is allowed. Another is repeating the tool and arguments through `$.tool.call` or `$.mcp.call`. A third is passing the model's command or text whole into a `$.tool.call` of a command or script tool: Bash, PowerShell, Monitor, REPL or the desktop's workspace shell. All three count as matches against the model calls that the sec-default mod remembers.